On the train, Mei opened Claude Desktop on third-party (3P) on her Windows laptop while the company file server was out of reach. Later, at the office, she attached a folder on her mapped drive. Claude could read and edit her firmware source files there, yet the build command could not find the drive.

The cause is timing. Code runs inside a sandbox VM, and what the agent can do on a network drive depends on the drive's state when that sandbox started. If the drive was unreachable at sandbox start, or was mapped afterward, file tools still work but shell commands cannot reach it. Mei's fix is to copy the relevant files to a local folder, attach that folder, and run the build or script against the local copy.